**Q: We run Claude Desktop on Amazon Bedrock, and our developers SSH into build servers. Can those remote sessions log in to AWS using credentials that live on the server?**

Yes. In a Claude Desktop SSH remote session on Amazon Bedrock, the Claude Code engine on the SSH host can sign in with an AWS profile on that host. Your developers can also resume a Claude Code session that is saved on the host.

Check two requirements before you plan around it. Signing in with the host's profile needs Claude Desktop 7.37095.0 or later, and the host has to run Linux or macOS.